A developer at a small hotel group sees that a room's nightly rate changes with the dates a traveler searches. He is about to model each rate as a version of the product, the way a shirt has sizes.

Claude Commerce Agents, in Anthropic's anthropics/commerce-agents repository, handles this differently. A price or availability computed per request is not a variant. That covers a nightly rate for searched dates, a fare for a party size, and a seat. The request's dimensions arrive as search filters, and the record returned is a quote for that context. The repository's travel example prices its stays this way. There is an allowance that may apply to his hotels: a booking engine whose room types are stocked and priced apart may still list them as variants of a property.